**What `Terminating` guarantees for a sandbox pod**

`Terminating`, shown for a sandbox pod on a Kubernetes cluster that runs self-hosted Claude Managed Agents, doesn't prove that the pod's code has ended. On a node that is `Ready`, the code can stay active for up to 6 minutes. On a node that isn't `Ready`, no time limit applies. Sending a second delete won't always shorten that window, and the `--force` flag only hides the pod.